# How to add a registry to the Legal Builder Hub watchlist

The Legal Builder Hub plugin, from Anthropic's anthropics/claude-for-legal repository, looks for community legal skills in registries, which are collections of skills that the user has chosen to watch. Its registry-browser skill both searches those registries and extends the list. Wanting to add a new registry to the watchlist is one of the intended occasions for using it, alongside requests phrased as "browse", "search skills", "find a skill for" or "what's out there for".

**Know where the list is kept.** The skill reads the watched registries from this file:

```
~/.claude/plugins/config/claude-for-legal/legal-builder-hub/CLAUDE.md
```

**Know the starting point.** The default registry is lpm-skills, a set of 14 legal project management skills that are practice-agnostic. The skill describes it as a good starting point and leaves space for other registries to be added as the ecosystem grows.

**Supply the URL.** When you have a URL for a registry that is not yet on the watchlist, give it to registry-browser. The skill tells Claude to proceed in this order:

1. Fetch the URL and validate that it is a skills repo, meaning that it has `skills/` or `.claude-plugin/`.
2. Show you what the registry contains.
3. Add it to the watched registries in the same `CLAUDE.md` file once you confirm.

**Confirm after looking.** The addition depends on your confirmation, which comes after the contents have been shown.